**Admin permissions on Claude Enterprise custom roles**

Admin permissions are the part of a Claude Enterprise custom role that delegates access to admin settings, such as billing, user management or privacy, to members who don't hold the Owner role. They are set per role on the Permissions tab. Configuring them is optional. A role whose admin permissions are left unconfigured grants no admin access, and administration remains with the organization's Owners and Primary Owners.